A landscaper on a job site is working out a planting list with Claude on her Android phone. She wants this chat labeled with the client's street so that she can find it next week, and she doesn't want to leave the screen to do it.

Claude for Android, listed on Google Play as Claude by Anthropic, can rename or delete the conversation that is currently open. On a consumer plan like Claude Free or Claude Pro, she does the following:

1. Tap the "⋮" menu in the top right.
2. Tap "Rename" or "Delete."
3. When deleting, tap "Delete" again in the confirmation prompt.

She picks "Rename" for the planting list. Later, when she opens a finished chat about mulch quantities, the same menu lets her delete it after that confirming tap.